Finding vulnerabilities across the enterprise and then patching them quickly were the two steps that KPMG's Todd Lohr described when Anthropic interviewed him for a piece published on November 23, 2026. Lohr, KPMG US Vice Chair and Head of Client Technology & Innovation, said KPMG had built frontier AI cybersecurity services. For the second step, patching and securing the enterprise against the weaknesses found, he said the firm used AI. For the first step, looking at the vulnerabilities, the model he named was Claude Mythos.